After inheriting an organization's Claude API setup from a colleague who changed teams, Tomás has no record of where its trace data is being sent. He cares most about two workspaces that his group owns, and he would like to see the recent additions before the old ones.

The Claude API answers this with the list call of its Telemetry Destinations endpoints. A telemetry destination is an OpenTelemetry destination registered for the organization, and one request returns them:

```
GET /v1/organizations/telemetry_destinations
```

The results are ordered newest first, so the most recently registered destinations appear at the top. The call can optionally return only the destinations that cover given workspaces. Tomás can therefore run it once without narrowing to see the whole organization, and again restricted to his two workspaces to see which destinations cover them.